A tempting shortcut for keeping certain calls out of an organization's Zero Data Retention setup on Claude Platform is to point them at a model with no data retention requirement. The shortcut fails when the setup is in effect for the workspace that those calls use, since all models in the workspace are included. Moving the calls to a different workspace is what works, and creating one leaves existing workspaces and Developer API keys unchanged. The offering with this workspace-wide rule is Enterprise Frontier Safeguards (EFS), currently in beta.